Among the twelve-month success criteria of the Model Context Protocol (MCP) Governance Working Group (by 2027 Q4, assuming charter approval in November 2026), one concerns advice and one concerns meetings. The group's advisory inputs to Core Maintainers must be documented in at least 1 contested governance decision. In addition, no session may have been cancelled for lack of an agenda in the preceding 6 months, unless there is a documented cadence change instead.